**My scheduled Claude agent deployment started a little after the time shown in `upcoming_runs_at`. I'm guessing a slight delay like that is by design?**

Your guess is correct. Each scheduled fire of an `anthropic_beta_deployment`, the deployment resource in the Anthropic Terraform provider, is offset by a small per-schedule jitter. As a result, a run actually starts at or shortly after the time listed in the read-only `schedule.cron.upcoming_runs_at` attribute.

Treat those listed timestamps as the earliest start of each run rather than an exact one. To see when the most recent scheduled run actually started, read `schedule.cron.last_run_at`.